# Three Ways an MCP App Widget Gets Its Size, Compared

A widget in an MCP app lives in an iframe that the chat host mounts, and it uses the `App` class from `@modelcontextprotocol/ext-apps`. The `build-mcp-app` skill in Anthropic's `mcp-server-dev` plugin describes three mechanisms that affect its size.

| Mechanism | Direction | Effect |
|---|---|---|
| `autoResize: true` | Widget reports to host | A `ResizeObserver` emits `ui/notifications/size-changed`, and the iframe height follows the content |
| `containerDimensions.{maxHeight,width}` | Host informs widget | The widget sizes its render to these values in place of hard-coded pixels |
| `app.requestDisplayMode({ mode })` | Widget asks, host answers | Switches among `"inline"`, `"pip"` and `"fullscreen"` |

The first is an option passed when constructing `App`. Omitting it leaves a fixed-height frame that clips tall renders, so any widget with data-dependent height should enable it.

The second belongs to the host context, the object through which the host describes its state. Two neighboring fields also shape layout and interaction: `safeAreaInsets` gives padding for notches or the composer overlay, and `deviceCapabilities.touch` signals that hover-only affordances should switch to tap, using `pointerdown`.

The third depends on further context fields. `displayMode` names the current mode, while `availableDisplayModes` lists the valid targets. A widget checks `getHostContext().availableDisplayModes` before making a request and hides the control for any mode the host does not offer. The host responds by firing `onhostcontextchanged` with a fresh `displayMode` and `containerDimensions`, and the widget re-renders.

Appearance travels in that context too: `theme` is `"light"` or `"dark"`, and `styles.variables` holds host CSS tokens that go to `applyHostStyleVariables()` so colors and fonts match the host chrome.